An operations manager at a distributed software company likes changing Claude Code rules in one central place and having them delivered to everyone. She added the approved remote hosts there and assumed that the laptops needed nothing further.

That central delivery is server-managed settings, and for Claude Desktop's SSH settings it isn't enough alone. If `sshHostAllowlist`, the list of hosts approved for SSH sessions, is set only in server-managed settings, Desktop can allow any host while it doesn't have the organization's settings.

An organization that delivers server-managed settings should set the keys `sshConfigs`, `sshHostAllowlist` and `disableDesktopLocalSessions` there and also in Claude Code's managed settings on each computer. For the allowlist, she sets the same list in both places. On a computer, that means Claude Code's MDM policy if one exists, otherwise the managed settings file. These steps apply to users who sign in with a Claude account.